**Q: Once the Claude Security GitHub Action is installed, any finding at all blocks the merge, doesn't it?**

No, on two counts. First, the `fail_on` input decides which findings fail the job, and its default covers only the top two severities:

- `confident-high`: CRITICAL or HIGH findings of high confidence
- `high`: any CRITICAL or HIGH finding (the default)
- `medium`: any CRITICAL, HIGH or MEDIUM finding
- `any`: any finding
- `never`: no finding

Second, a failed job blocks the merge only if it is a required status check. In the Claude Security plugin's sample workflow, the job to require is `claude-security`. AI agents set each severity and confidence, and both can change between runs.